The Zoom Meeting SDK for Linux is marked as recommended for bots in the meeting-bots guide of the partner-built Zoom plugin (anthropics/knowledge-work-plugins). The guide presents Real-time Media Streams (RTMS) as the alternative for invisible bots. It also links two of Zoom's samples: the modern headless sample at github.com/zoom/meetingsdk-headless-linux-sample and the traditional raw recording sample at github.com/zoom/meetingsdk-linux-raw-recording-sample.